**Q: I'd love to use Claude's web search, but I can't have answers built on random forum threads. Is there a way to keep it to sites I trust?**

Yes. Use the `allowed_domains` field in the web search tool's entry in your Messages API request. Unless you restrict it, nothing limits which sites Claude can search, and the open web is full of forum posts and reseller sites. With `allowed_domains`, search results are limited to the sites you name.

Meridian, a fictional engineering consultancy, checks the Canadian standards cited in a proposal against official sources only. It names two standards and certification bodies and two governments:

```json
{
  "type": "web_search_20260209",
  "name": "web_search",
  "allowed_domains": ["csagroup.org", "cwbgroup.org", "ontario.ca", "canada.ca"]
}
```